The operations manager of a small biotech startup administers its Team plan. She is writing an internal note on when staff lost their desktop research app, and her draft says January, because she assumed that every organization plan got the later cutoff.

The draft needs correcting. For organizations on a Team plan, access to the Claude Science desktop app ended on December 16, 2026, the same date as for Pro, Max and Ultra plans. The later date of January 8, 2027 applied to Enterprise plans only.

Her note should give December 16, 2026 and tell staff that Claude Science is now in Claude. It should also warn them that saved work won't be deleted but won't move automatically, and that it is added to Claude at claude.ai/move-claude-science.